**Q: What kind of key and scope do I need to read a Connector Request Block through the Claude API?**

Get Connector Request Block (`GET /v1/organizations/connector_request_blocks/{directory_connector_id}`) accepts two kinds of credential:

- An Admin API key with the `read:connectors` scope or the `read:org_audit` scope.
- A Compliance Access Key with the `read:compliance_org_data` scope, which is accepted only while the Compliance API is enabled.

The endpoint returns the block that stops your organization's members from asking for one directory connector. Whichever key you choose, send `anthropic-beta: ce-connectors-2026-09-16` with the request. The endpoint belongs to the beta Connectors API, which serves Claude Enterprise organizations only and is not offered to Claude Platform (Claude Console) organizations or organizations with HIPAA readiness enabled.